`ANTHROPIC_AUTH_TOKEN`, `ANTHROPIC_API_KEY`, and `apiKeyHelper` are the three places where Claude Code accepts a credential for an LLM gateway, the organization's proxy to the model provider. `ANTHROPIC_AUTH_TOKEN` fits when the gateway team said "bearer token" or "Authorization header". `ANTHROPIC_API_KEY` fits "API key" or "x-api-key". `apiKeyHelper` serves a credential that rotates or comes from a vault. `ANTHROPIC_AUTH_TOKEN` is also the one to try when nobody named the kind, and a verification request sent to the gateway reveals whether to switch.